**Q: So when Claude Duet buys supplies through Link, my real card number isn't handed over, right?**

Right. In the US, Claude Duet, Anthropic's proactive agent app, can buy things for your business with Link, which is Stripe's digital wallet. The purchase has two checks. Claude Duet first confirms the item with you, and Link then asks you to approve the spend. Payment goes through a virtual card, which is why your actual card number isn't shared. There is a second option, also in the US: Claude Duet can check out at online stores using Shop Pay from Shopify.